**Blocking a tool when permissions are bypassed**

A Python Claude Agent SDK app might set `allowed_tools=["Read", "Grep"]`, switch to `bypassPermissions` mode and expect the agent to stay read-only. It won't, because that mode has Claude Code approve most calls to unlisted tools too, file edits and shell commands among them. Keeping a particular tool out of use calls for a deny rule rather than a shorter allow list. The option for that is `disallowed_tools`, as in `disallowed_tools=["Bash"]`, and its TypeScript name is `disallowedTools`.